Stage, mount, collect: those three steps move data through one kind of self-hosted Claude Managed Agents sandbox. The inputs for a session are first gathered in a directory. That directory becomes the agent's working directory by being mounted as such, and the outputs are picked up after exit. This procedure applies when the sandbox is a per-session container that you start yourself.